**Telling whether a telemetry test passed**

A 200 status does not show that a telemetry destination accepted a test span, because the beta Claude API returns 200 both when the destination replies with a 2xx status and when it does not. The place to look is `result`: type `success` marks one outcome, and type `failure` marks the other, with `error` holding the reason. This applies to Test a Telemetry Destination:

```
POST /v1/organizations/telemetry_destinations/{destination_id}/test
```